`my-plugin/hooks/hooks.json` is the file that holds a Claude Code plugin's hooks, which run when an event they match fires. When you convert a `.claude/` setup and have hooks in `.claude/settings.json` or `.claude/settings.local.json`, create the directory from the project root:

```bash
mkdir -p my-plugin/hooks
```

Create `hooks.json` inside it and copy in the `hooks` object from your settings file. The plugin file uses the same format as the settings file, so the object needs no translation.